`source` is an optional top-level object in the hillclimb `state.json` (Claude Platform eval report tooling, schema v2). It records provenance, and the report displays it as a grey header bar. Its four fields give the relative path of the data dir, a file count, a content hash and a generation time.

```ts
source?: {
  path:         string,  // relative path of the data dir
  n_files:      number,
  content_sha:  string,  // sha256 over sorted (relpath, file-sha) pairs
  generated_at: string,  // ISO 8601
}
```